**Claude Code says `Worktree not removed` after I tried to delete a background session. Did something break, and what should I do now?**

The message tells you that removal of the session's worktree, the isolated git checkout where the background session edited files, didn't finish. The step that fell short was run either by Claude Code itself or by your `WorktreeRemove` hook, if you have configured one.

Secure your work before doing anything else. Push any commits you want to keep, and copy out any files you still need. After that, follow the instructions in the message. Keep in mind that deleting a session in agent view (`claude agents`, in research preview) removes a Claude-created worktree including its uncommitted changes, so saving work first matters.